A technology analyst at a manufacturing firm reads industry forecasts in one window and drafts memos with an AI assistant in another. She wonders whether her research provider has done anything to join the two. Her provider is IDC Research (IDC), and it has. In an article dated October 28, 2026, Anthropic announced that IDC had worked with it to bring IDC Quanta, IDC's technology intelligence platform, into Claude, with availability to IDC customers that day. Customers could now ask questions in Claude and get answers enriched with IDC's forecasts, market data and research. The same article reported that IDC had also rolled Claude out across its own company, where teams use it every day. Anthropic's article describes IDC as a global leader in technology intelligence for more than 60 years.